**A case that self-service recovery doesn't cover**

Normally, a developer who archives the account that bills a Linked billing app's customers can choose a replacement on the app's **Client authentication** tab. That stops being possible if the app's default workspace has also been archived: the Claude Console is unable to select another operator service account, and nothing bills as the app without one. For this combination in Linked billing (beta on the Claude API), the developer has to get in touch with Anthropic support.